A senior attorney finds the bracketed markers in her drafts cluttered and asks her AI governance tool to stop adding them.

Under the `/ai-governance-legal:customize` skill in Anthropic's anthropics/claude-for-legal repository, a request to turn off a guardrail gets an explanation first. Claude is told to say what the guardrail protects against and confirm that the user understands the trade-off. Most guardrails are adjustable, but three are structural, each labeled "load-bearing, don't remove":

- The `[review]` flag mechanism, which tells the user when legal judgment is needed rather than giving a confident wrong answer.
- Source attribution tags on retrieved content.
- `[verify]` tags on cited statutes and regulations.

If the markers that bother her belong to these three, the skill's instruction is to keep them in place.